`toolRunner` under `client.beta.messages` is the TypeScript SDK's beta helper for Claude's agentic loop. Given `stream: true`, each `for await` iteration over it produces a `BetaMessageStream`. That stream is iterable too, yielding events, and awaiting its `finalMessage()` method gives the accumulated message. Here `calculateSumTool` is a tool defined earlier.

```typescript
const runner = client.beta.messages.toolRunner({
  model: "claude-opus-5-6",
  max_tokens: 1024,
  messages: [{ role: "user", content: "What is 15 + 27?" }],
  tools: [calculateSumTool],
  stream: true
});

for await (const messageStream of runner) {
  for await (const event of messageStream) {
    console.log("event:", event);
  }
  console.log("message:", await messageStream.finalMessage());
}
```